May 28, 2027 is the earliest date on which Anthropic will retire one of its legacy Opus models. A developer scheduling a migration to Claude Opus 5.6 can treat that day as a lower bound: the retirement will not come before it. The commitment applies to Claude Opus 4.8, whose Claude API model ID is `claude-opus-4-8`.